A dashboard that tracks fast mode traffic on the Claude API might show two things for each direction: tokens left and when the limit resets. Responses supply all four values. On the input side, the count left is in `anthropic-fast-input-tokens-remaining` and the reset time is in `anthropic-fast-input-tokens-reset`. On the output side, the matching headers are `anthropic-fast-output-tokens-remaining` and `anthropic-fast-output-tokens-reset`.